Some restaurant menus in a test set have five dishes and others have ninety, yet a Claude-powered menu translation tool reports an identical `cost_usd` for each of them. The figure is not zero and looks believable, so the developer is inclined to accept it.

A flat constant deserves the same suspicion as a zero. In an eval, where a runner script passes each input example through the Claude app and records metrics for every case, a metric that never changes across all cases is almost never a real measurement. The usual causes are a field-name mismatch, a silent lookup failure, or a fallback default that hid an exception. The developer traces how the runner fills that column, looks for a default standing in for each case's own value, and treats the number as a fault to fix before reporting it.